**Getting an ID for an end customer in the Claude API beta**

An organization that makes Claude API requests on behalf of its end customers can obtain an ID for each customer to send on those requests. Registering the customer produces that ID:

```
POST /v1/user_profiles
```

The registered record is a user profile, and this beta call is named Create User Profile. To review the profiles that the organization has, a GET to `/v1/user_profiles` lists them, with the most recent first unless the default order is changed; that call is List User Profiles.